**Q: Any usage limit changes announced at Code w/ Claude SF 2026?**

Two. At Code w/ Claude SF 2026, its annual developer conference, Anthropic announced that it had doubled rate limits on Claude Code and raised API limits for Claude Opus. Note the difference in wording: the Claude Code limits were doubled, while the Claude Opus API limits were described as raised. Anthropic's stated purpose was to let developers, startups, and enterprises build more reliably at scale. Neither change was still pending when Anthropic published its recap on May 12, 2026, which said that both were already live.